The MCP SDK Working Group handles release coordination for the official Model Context Protocol (MCP) SDKs. Specifically, it aligns the release plans of Tier-1 SDKs, a tier of the SDK Tiering System, with the version dates of the MCP specification. The purpose of this alignment is that protocol features land in the SDKs on the timelines that their tier requires.